Shell configuration, git configuration and two other sensitive files are kept out of reach of sandboxed writes without any `denyWrite` entry. On the git side this covers `.gitmodules` and `.gitconfig`; for shells it covers `.profile`, `.zprofile`, `.zshrc`, `.bash_profile` and `.bashrc`; and `.mcp.json` and `.ripgreprc` complete the set. Together they form the always-blocked files list in Anthropic Sandbox Runtime (srt).